Travelers using a restaurant-finder app photograph menus in Spanish, Thai or Greek, ask what a dish is, and want the app to look up table availability. The developer has started a spreadsheet to work out which Claude model can read photos, which handles other languages, and which can call the booking function.

Those columns come out the same for every current model on Claude Platform. Claude Fable 5.2, Claude Opus 5.6, Claude Sonnet 5.6 and Claude Haiku 5.5 all accept text and images as input, produce text as output, have multilingual capabilities, and support tool use. With a custom tool, Claude asks for the call, and the app's code runs it and returns the result. The developer can therefore choose among `claude-fable-5-2`, `claude-opus-5-6`, `claude-sonnet-5-6` and `claude-haiku-5-5` on capability, speed and price.